# How to retire a polling loop for Managed Agents sessions

Suppose a service asks the Claude API every minute whether its Claude Managed Agents sessions have changed. Webhooks remove the need for that loop: the platform notifies your endpoint when a major state change happens. The feature is in beta on both the Claude API and Claude Platform on AWS, under the beta header `managed-agents-2026-04-01`.

1. **Separate live work from status checks.** Most real-time interaction with a session belongs on its SSE (server-sent events) event stream. Move only the "has something major changed?" checks to webhooks.

2. **Keep the fetch code.** A delivery identifies the event by `type` and `id` and omits the full object. The `GET` call that the loop made on a timer now runs when a webhook arrives. Since the object is read at handling time, a retried delivery cannot hand you stale data, and every delivery stays small.

3. **Leave async tool calls on the stream.** It is tempting to treat the `session.status_idled` webhook, which means the agent is awaiting input, as the cue to answer every pending tool call. With async tools, though, a call can wait for your answer while the session status remains `running`, and that webhook might never fire for it. Answer those calls as they arrive on the event stream.

4. **Keep your session cleanup.** Switching notification methods changes nothing about storage. A session is stateful, and its transcript remains until you delete it. Managed Agents, webhooks included, is not eligible for zero data retention (ZDR), except when self-hosted under Legacy ZDR.